**Is `claude mcp add` a slash command? And what's the `command` field in my MCP config?**

*The word "command" is everywhere in Claude Code and I can't tell whether these are all connected.*

They aren't; the word has three unrelated meanings. First, prompt commands are reusable instructions you invoke by typing `/name`, like `/compact`. Second, `claude mcp add` is a subcommand of the `claude` CLI, which has nothing to do with prompt commands. Third, the `command` field in a stdio MCP server entry names the executable that Claude Code launches to start that server. So `claude mcp add` isn't a slash command, and the `command` field doesn't point to one.